A `role: "system"` entry in the Claude API `messages` array, used for operator instructions on models and platforms that support mid-conversation system messages, has to satisfy three position rules:

1. It cannot be `messages[0]`. The initial prompt goes in top-level `system`.
2. The entry before it must be a `user` message, or an `assistant` message that ends in server-tool use.
3. It must be the last item in `messages`, or the item after it must be an `assistant` turn.

An array ordered user, system, user therefore breaks the third rule.